**Q: Exaforce + Claude: what gets pulled in?**

Three kinds of data: activity, chat, and file data from the Claude Compliance API. Exaforce ingests them into the Exaforce Agentic SOC Platform (SOC stands for security operations center), which gives security teams a governed, SOC-ready view of Claude usage. Analysts can monitor, detect, and investigate risky activity alongside their broader security signals.

The Compliance API is the interface that security platforms use to access Claude activity, and it is offered to Claude Enterprise plans and Claude Platform customers. Chats and uploaded files are part of the conversation content available for Claude Enterprise. For Claude Platform, the API provides activity feed events only, without prompts or model responses. Exaforce has a setup guide for connecting the integration.